**Giving a Slack channel one repository or skill without a bundle (Claude Tag)**

Sometimes a Slack channel needs just one more thing from Claude Tag, such as a single repository or skill, and going through a bundle isn't necessary. At `claude.ai/admin-settings/claude-tag`, go to **Claude's access**, then the **Channels** tab, and open the channel's page. A workspace's page or the **Slack** page, which covers everything connected, works the same way. There, select **Add** under **Claude's access** and pick the kind: **Connector**, **Repository**, **Plugin**, or **Skill**. The dialog starts on the matching tab, and you can move among **Connectors**, **Plugins**, **Skills**, and **Repositories** from there.